Which call comes first, and what has to be undone at exit? Marco, an engineer at a fitness studio chain, is sketching the `main()` of a Windows console program for live video classes and wants the sequence right before filling in details. The Windows console example for the Zoom Video SDK in the Zoom plugin for Claude follows this order:

```cpp
IZoomVideoSDK* sdk = CreateZoomVideoSDKObj();
sdk->initialize(params);
sdk->addListener(new MyDelegate());
sdk->joinSession(context);

// Windows message loop runs here

sdk->leaveSession(false);
sdk->cleanup();
```

`CreateZoomVideoSDKObj()` returns an `IZoomVideoSDK*`. After initialization, the delegate (the object whose methods receive callbacks) is registered, which must happen before joining. The message loop comes next, because the SDK delivers callbacks through Windows messages that the program has to process. Once the loop ends, the example calls `leaveSession(false)` and then `cleanup()`.